**If I help maintain the Zoom plugin for Claude, am I right that a change to Zoom's endpoint definitions means the Scribe skill needs another look? Anything else?**

Yes, and there are two more triggers. The Scribe skill in the partner-built Zoom plugin (anthropics/knowledge-work-plugins), which covers Zoom's file/storage transcription service, names three events that call for a re-review. One is a change to `api-hub/ai-services/methods/endpoints.json`. Another is the Zoom AI Services docs renaming Build/API credentials again, which relates to the inconsistent credential names the skill already tracks, such as `API key` and `SDK key`. The last is the quickstart sample changing its webhook or upload patterns.